# Pull request: handle `"tool_call"` frames in the Inference hooks server (Python)

**Summary.** Our AI security server answers Anthropic's Inference hooks requests (Claude Enterprise only) with allow or deny verdicts. So far it has parsed only prompt frames, which carry the transcript. This change extracts the calls from tool call frames.

```python
KNOWN_TYPES = {"platform", "application", "third_party", "client"}


def listed_calls(frame):
    latest = frame["messages"][-1]
    return [b for b in latest["content"] if b["type"] == "tool_use"]


def describe(block):
    info = block["tool_info"]
    if info["type"] not in KNOWN_TYPES:
        return {"type": info["type"], "recognized": False}
    return {**info, "recognized": True}


def frame_allowed(frame, call_allowed):
    return all(call_allowed(b, describe(b)) for b in listed_calls(frame))
```

**No new route.** Tool call frames reach the prompt frame's endpoint with identical headers, signature and top-level fields, so the existing signature check applies.

**Why `[-1]`.** Today `messages` holds a single `assistant` message: any `text` blocks plus one `tool_use` block per listed call, in the order the model produced them. The protocol may later put earlier messages in front of it, so the code takes the last entry. History is absent because the prompt frame sent ahead of that model call already delivered it. To join the two, use `session_id`, which matches on both frames where it is set. Each frame has an opaque `request_id` of its own.

**Why only `type` is indexed.** It is the one `tool_info` field on every tool. Inapplicable or unknown fields are omitted, never `null`, and `{"type": "client"}` is a complete object. An unfamiliar `type` must still produce a verdict, with no error, and no other field can be expected beside it.

**Why `all(...)`.** One verdict covers every call in the frame, so a single failing call denies the set.